Switching a request from Claude Haiku 4.5 to Claude Haiku 5.5 produces a 400 error if `messages` still ends with an `assistant` message. That final message is a prefill, and the Claude API takes it only on Claude 4.5 and earlier models. Even there, the model must not be retired on the platform being used, since retired models fail on every request. On the other models, the fix is to end `messages` with a `user` message and use an alternative to a prefill.